Will a failed request run again after an encryption key problem on Claude Platform? After a revoked or disabled key, no: requests that failed in the meantime aren't retried. During an outage of the key management service, the Message Batches API keeps retrying until the key is available or the batch expires, and you can retry Messages API requests yourself. Both cases concern the customer-managed key (CMEK), which you hold and attach to a workspace.